**Q: My manager says being good at delegating to AI means automating as much as we possibly can. Is that what the AI Fluency framework teaches?**

No. Claude Academy's AI Fluency Framework Foundations course says directly that automating everything is not the aim of Delegation, its competency for deciding how work is shared between people and AI. The aim is to build the most effective human-AI partnership for the particular task or goal at hand. That can mean letting AI handle some parts independently, working on other parts jointly, and keeping some parts entirely with a person. The thing to judge is how well the partnership serves the task, not how much of the task was automated.